**Q: I've run SCIM rollouts before. The emails are now updated in OneLogin SCIM, yet one person still can't log in to Claude. What's left?**

Look for leftovers from the period when the emails didn't match. One is a rogue free organization, created when the person bypassed your organization and ended up on a free personal account. The other is a ghost account, a seat originally provisioned under the wrong email. Anthropic Support can help clean up either. Then have the person clear browser cookies for claude.ai and retry the login. The advice is for Claude Enterprise plans and Console organizations that provision people through SCIM.